**Q: I keep seeing two nearly identical tool config types in the beta Managed Agents API, one ending in "Params" and one not. What's the difference?**

`BetaManagedAgentsAgentToolConfig` is the configuration for a specific agent tool. `BetaManagedAgentsAgentToolConfigParams` is a configuration override for a specific tool within a toolset.

Each is a union type, meaning that a value takes the form of one of several alternatives, and each union has eight per-tool members. The first includes `BetaManagedAgentsBashToolConfig`, `BetaManagedAgentsEditToolConfig` and `BetaManagedAgentsReadToolConfig`, plus five more. The second includes the matching `BetaManagedAgentsBashToolConfigParams`, `BetaManagedAgentsEditToolConfigParams` and `BetaManagedAgentsReadToolConfigParams`, again with five more. An override for the bash tool within a toolset therefore uses `BetaManagedAgentsBashToolConfigParams`.